A screenshot lands in the ops channel of a parcel-locker company. The error speaks of an "accepted risk" and a "reason," while the team's notes only list errors about an "attestation" and a "comment." Someone assumes it is a third, unknown problem.

It is the same pair of refusals under different vocabulary. The Security posture page in claude.ai has two messages about an attestation's comment: one says the page no longer shows the comment for the organization, the other says a comment couldn't be loaded. For an accepted risk on an automatic control or an information-only control, both say "accepted risk" in place of "attestation" and "reason" in place of "comment."

So the team maps the words back and follows the usual steps. A reason no longer shown means contacting the Anthropic account team without retrying or clearing first. A reason that couldn't be loaded means reloading, and not clearing.